The `docker compose down --remove-orphans` command is the shutdown step for the development-only Compose stack of self-hosted Claude Managed Agents, which consists of the server, its PostgreSQL database and the workers that run sessions in sandbox containers. Run it in the terminal kept for `docker compose` commands, not the one set up for the `ant` CLI:

```bash
docker compose down --remove-orphans
```

The containers are deleted. The database and the volumes that store each session's files are left in place.